On his first day watching an automated review, an intake coordinator at a Medicaid managed care organization wants to see what is being looked up and what came back. The Intake & Assessment subskill of Anthropic's Prior Authorization Review skill builds that visibility into Claude's instructions. Before each call to an MCP connector (a data service such as the NPI provider lookup) or each WebFetch call, Claude tells the user which connector is being used and what data is being queried. After results arrive, it displays a brief summary of the findings. Each MCP connector invocation is also followed by a success notification, for example:

```
✅🔢 ICD-10 MCP Connector invoked successfully
```

The notifications exist for user visibility, and forgetting them is listed as a mistake to avoid.